**My Claude Managed Agents coordinator has a few subagents plus an advisor. The advisor never shows up in `list_agents`. How do I let the coordinator message it with `send_to_agent`, and how do the subagents ask it for help?**

Neither is possible. The advisor, a model consulted mid-turn for strategic guidance, is not a roster agent, meaning it is not one of the agents the coordinator delegates to. That is why the coordinator's `list_agents` tool doesn't show it, and `send_to_agent` can't reach it. Access is limited to the session's primary thread, where your coordinator runs. Roster agents working in their own threads cannot consult the advisor. Its absence from `list_agents` is expected in Managed Agents (beta) and does not indicate a configuration mistake.